Delegation, the AI Fluency competency concerned with deciding what work a person does and what work AI does, has three key components in Claude Academy's AI Fluency Framework Foundations course. Problem Awareness is understanding your goals and the work involved in reaching them. Platform Awareness is knowing what different AI systems can do. Task Delegation is strategically dividing the work between you and AI.